**Which API should I build on for adaptive thinking if my only choices are Google-managed Google Cloud and Microsoft Foundry?**

Build on the Messages API. Adaptive thinking, in which Claude determines per request whether to think and how much, has the status "Available" for the Messages API on Claude Models on Google Cloud (Google managed), on Microsoft Foundry (hosted on Anthropic), and on Microsoft Foundry (hosted on Azure). None of those three lists Managed Agents for adaptive thinking. The platforms that do list Managed Agents for it are the Claude API, Claude Platform on AWS, and Claude Models on Google Cloud (Anthropic managed). Check your model too: the Azure-hosted option lists 7 models, while the other two list 17.